**How do I take a Slack channel out of Claude Tag through the API?**

Send a `DELETE` request to `/v1/organizations/claude_tag/slack_channels/{id}`. This is the Claude API's Remove Slack Channel endpoint, a beta organization endpoint, and `{id}` is the channel's identifier, which begins with `slch_`.

Treat the call as final. It removes the channel from Claude Tag, and the data that it deletes, including the channel's stored settings, sessions and memory, cannot be restored afterward. The request also has a precondition: while `enabled` resolves to `true` for the channel, it is refused with HTTP 400, so set `enabled` to `false` on the channel before you send it.